**Won't my MCP server's `on_subscribe` run exactly once per poll subscriber? I assumed the SDK saves leases across restarts.**

It doesn't save them. The non-normative SDK guidance of SEP-3415, the MCP Events Extension created 2026-10-05, describes the poll lease table, which tracks active poll subscriptions, as ephemeral SDK state and not protocol state. It is never persisted. After a server restart, the next poll for a subscription counts as first sight again, and `on_subscribe`, the hook that sets up the upstream listener, fires a second time. This is the correct behavior, because the upstream listener also has to be established again. Server authors SHOULD therefore write `on_subscribe` to be idempotent, so that a repeated call for the same subscription, such as joining the same Slack channel, is safe.